Priya runs IT for an architecture studio where everyone already has a company Google account. She wants staff to open Claude with that same login, and she would like accounts to be created without inviting each person by hand.

Claude can use Google Workspace as its identity provider, meaning the system that confirms who a user is. This covers two things: single sign-on (SSO), where people sign in to Claude with their Google Workspace identity, and automated user provisioning, where accounts are set up for them. The option applies to Team plans, Enterprise plans, and Console organizations. A Console organization qualifies only if it has a parent organization. The provisioning method depends on the plan: SCIM provisioning is limited to Enterprise plans and eligible Console organizations, while a Team plan such as Priya's can use JIT provisioning.